Why would a cheap first pass followed by `high` effort retries solve about 97% of a SWE-bench Pro subset, when Claude Opus 5.5 at a fixed `high` solved 95.3%? Mostly because failed tasks got another chance. Anthropic found a similar score when both the first run and the retries used `high`, though that costs more money. A team should therefore expect a smaller bill, and should not count on a real accuracy gain, when it adopts re-running failures at higher effort on Claude Platform.